**Redacting secrets: where the step sits in the bash tool loop**

Redaction, in an application that implements the Claude API bash tool (`bash_20250124`), removes credentials and other secrets from command output. Its place is between two events: after your shell has run the command from Claude's `tool_use` block, and before the output is returned to Claude in a `tool_result` block. The application performs it, because the bash tool is a client tool whose session the application owns. It is one of the controls to add beyond isolating the session.